**Data controls API changes don't end the Google Cloud obligation**

The data controls API, in beta, can replace, remove, or turn off a key or bucket set on an end customer's user profile. After any of those three actions, whoever holds the key or bucket must keep it working in Google Cloud. Anthropic continues to need it for data that has already been stored. The warning applies to customer-held resources in Enterprise Frontier Safeguards (EFS), also a beta feature, on Claude Models on Google Cloud (Google managed).